**Q: What does handing Claude Code a first task look like in Anthropic's Foundations webinar?**

In "Claude Code: Foundations," Anthropic's introductory webinar, the first task is a live bug. The session teaches three steps for getting there. You install the Claude Code CLI (command-line interface), you point it at a real repo, and you run the agentic loop on the bug. The webinar lists that loop as four stages: read, plan, act, observe. The same part of the session also explains what Claude Code is and shows plan mode, which lets you review the strategy before it executes.